**Keeping `claude -p` running when the config file is corrupted**

A non-interactive Claude Code start like `claude -p` normally ends with exit code 1 if `~/.claude.json` can't be parsed, printing `Configuration error in` and the file's path. That file holds account details, MCP servers, and per-project state. You may prefer that the run restore a backup and continue. Claude Code v2.1.348 and later can do this for `claude -p`, though it is not the default: you have to set `CLAUDE_CODE_RESTORE_CONFIG_FROM_BACKUP`.